Minutes can pass between two Claude Messages API requests with nothing in flight: no open request, and no connection held by the API. This pause arises under async tools after a slow call has been marked `status: "running"` and Claude has no further work or remarks until the result comes. Claude signals that state with a tool call, which the application deliberately holds without an answer until the slow tool is done. The tool being called is the wait tool, named `wait`.